Members of Claude for Government who send large chats over a slow connection were the target of an improvement in release 2026.12.16.1. Setups that use a web proxy or custom certificates were excluded from it. For other setups, the improvement depended on running Claude Code 2.1.340 or a newer version.